`anthropic-sdk-python` is one of eight SDK repositories that Anthropic keeps under `github.com/anthropics/`. All eight share the `anthropic-sdk-` prefix:

| Language | Repository |
| --- | --- |
| Python | `anthropic-sdk-python` |
| TypeScript | `anthropic-sdk-typescript` |
| Java | `anthropic-sdk-java` |
| Go | `anthropic-sdk-go` |
| Ruby | `anthropic-sdk-ruby` |
| C# | `anthropic-sdk-csharp` |
| PHP | `anthropic-sdk-php` |
| Rust | `anthropic-sdk-rust` |

The C# repository spells the language name as `csharp`.